**Which role gets retained data into our S3 bucket for EFS, and where can it write?**

Anthropic writes retained data for Enterprise Frontier Safeguards (EFS) through `anthropic-efs-${RoleDigest}-ingest`, where RoleDigest is the stack's own 20-character value. Its S3 grant in the CloudFormation template is one statement:

```yaml
- Sid: WriteSlabAndMedia
  Effect: Allow
  Action: ["s3:PutObject", "s3:AbortMultipartUpload", "s3:ListMultipartUploadParts"]
  Resource:
    - Fn::Sub: "${RetentionBucket.Arn}/slab/*"
    - Fn::Sub: "${RetentionBucket.Arn}/safeguards-data/slab/*"
    - Fn::Sub: "${RetentionBucket.Arn}/media/*"
    - Fn::Sub: "${RetentionBucket.Arn}/safeguards-data/media/*"
```

A second statement allows `kms:GenerateDataKey` and `kms:Decrypt` on the customer-held bucket's key, and only through S3. Nothing else is granted, so the ingest role can't read or delete objects, and it can't write outside those four prefixes.